**Q: Do analytics, spend limits and role management still have only beta methods in the Anthropic Python SDK?**

They don't. Version 2.4.0 of the Anthropic Python SDK (anthropic-sdk-python), released on 2026-11-02, added generally available (GA) methods for three areas: analytics, spend limits and RBAC (role-based access control). The same release added supporting types, including types for the analytics `group_by` option and for spend limit period filters. If you want to write against the GA methods for any of these three areas, 2.4.0 is the version that introduced them, so make it your minimum.